# Decision guide: three ways to handle `instructions` on a Terraform-managed Claude Tag channel

A Claude Enterprise team managing Claude Tag (beta) through the Anthropic Terraform provider has to settle how each setting is treated. The `instructions` setting makes a good test case, and the reasoning carries over to `enabled`, `model`, `environment_id` and `guest_policy`. Terraform clears any of these five that is missing from the required `settings` argument, unlike a direct API request, which leaves an omitted setting alone.

| You want | Do this | What the next apply does to an edit made in claude.ai or Slack |
| --- | --- | --- |
| Code decides the text | Declare `instructions` in `settings` | Restores the declared value |
| The channel inherits the text | Leave `instructions` out | Clears the edit |
| People edit the text by hand | Add it to `ignore_changes` | Keeps the edit |

The third option goes in the resource's `lifecycle` block:

```hcl
lifecycle {
  ignore_changes = [settings.instructions]
}
```

Two cautions shape the choice. A cleared value cannot be recovered; the channel simply inherits the setting from then on. And `ignore_changes` offers no protection on the first apply, which clears omitted settings when the channel is already set up (for a workspace resource, it always does). The plan warns about clearing without printing the stored values, so import the channel first if its current instructions are worth keeping.

For the first two rows, edits that will only be reverted can be prevented instead. An organization owner can turn on Claude Tag read-only mode, which stops most of these outside changes and leaves the provider unblocked.